**I assumed I had to ask for a button by name. How does the email-agent demo decide to offer one?**

You don't have to name it. Under the v2 Actions specification of the email-agent demo (claude-agent-sdk-demos repository), the chat agent creates an action instance, meaning a template filled in with concrete parameters, when it identifies a specific need during the conversation. Suppose you say, "I need to follow up on the ACME Corp invoice payment." The agent searches your emails, finds that Invoice #2024-001 is 15 days overdue, and creates an action for the reminder. It does so through a special format in its chat response:

```typescript
{
  type: "actions",
  actions: [ /* action instances */ ]
}
```

Treat this shape as a conceptual description of the agent's internal process.